Testing on a hotel concierge chat built with the Claude API has produced a clear fastest row, and the developer is about to paste its timing into an email and ship it. A measured latency search has three closing steps before that.

The developer chooses two results instead of one: the best at no more than today's cost, and the best within the agreed cost limit per task. Next, each change that was kept is removed once, which shows that change's share of the gain. Finally, both results are re-run in a fresh pass, over the same tasks, interleaved, with the current setup included as the baseline.

The email carries the fresh-pass numbers, since those are the ones reported, and the timings from earlier stages are not. The hotel group that asked for the work then decides; the search presents results and leaves the decision to its user.